A hosting option (Hosted on Azure or Hosted on Anthropic) determines whose infrastructure runs inference for Claude in Microsoft Foundry, and you pick it when configuring a deployment. Moving to the other option takes three steps:

1. Create a new deployment of the model's other hosting version, in the same Foundry resource or a new one.
2. Pass the new deployment name in the `model` parameter.
3. Delete the old deployment after traffic has moved.